**Q: When a Claude Enterprise role permission applies to the whole organization, what sort of values should I expect in `action`?**

Three kinds. On rows from the Claude API's List RBAC Role Permissions endpoint (`GET /v1/organizations/rbac_roles/{rbac_role_id}/permissions`) where `resource.type` is `organization`, the `action` is one of these:

1. A product-feature entitlement, for example `chat`.
2. An admin-panel permission entitlement, whose name follows the pattern `permission_*`.
3. A blanket capability-access mode, either `capability_access_all` or `capability_access_all_ga`. A blanket mode grants many product-feature entitlements through a single row, and neither mode grants model-access entitlements.

The `action` vocabulary follows the resource, so check the resource type before interpreting the string. The RBAC Roles API is available to Claude Enterprise organizations only.